A developer choosing a model for a build-fixing bot is assembling a slide that ranks command-line results from several places in one column. One row comes from Anthropic's Terminal-Bench 3.0 runs on Claude Managed Agents.

That row needs its own table. The scores are not comparable with the public Terminal-Bench leaderboard. They also cannot be set against the Terminal-Bench 4.0 results in the Claude Opus 5.5 system card, which come from Claude Code at `max` effort. The Managed Agents runs used version 3.0, `high` effort, custom shell and file-editor tools, and time limits 2.5 times the benchmark's own.

Each score is a raw pass rate over 148 attempts per model, from 74 tasks run twice. Single runs swing by 5 to 11 points, so the slide should not present a gap of a few points as settled.